Knowing roughly what pull request reviews will cost each month takes real numbers from a few representative repositories. Those numbers appear as **Avg $/run** in the **Repository breakdown** table at claude.ai/analytics/code-review, once several reviews have run and the week or month covering most of them is selected. To produce them, an organization sets a monthly spend limit and enables the chosen repositories with **Review runs** at **Manual (@claude review)** or **Once after PR creation**. This small pilot comes before rolling out Claude Code Review widely.